# Postmortem: an unread organization was reported as clean

**What happened.** A weekly report built on the Compliance API's Security posture endpoint (`GET /v1/compliance/organizations/{organization_id}/security_posture`) showed zero failed controls for one row. The request had returned 404 `not_found_error`, and the script turned that into an empty control list. A 404 says nothing about whether an organization has failed controls.

**Investigation.** The response body offered no lead, because this endpoint sends one body for all 404s, the same one a nonexistent path gets. We went through the possible causes by hand.

Identifier causes:

- The value is not a UUID, matches no organization, or refers to a deleted one.
- It is the parent organization's own ID, belongs to an organization under another parent, or falls outside what a single-organization key covers.

Availability causes:

- The organization is not on Claude Enterprise, or Security posture is unavailable to it, as with a Claude Console organization.
- Its Security posture page has been turned off.
- Security posture is available, yet the endpoint does not serve that organization.
- Availability could not be checked, in which case a later request can succeed.

**Root cause.** Someone had added the parent organization's ID to the list of targets. Only the `uuid` of a linked organization, as returned by List organizations, is valid.

**Changes.**

1. A 404 now renders as "no result", and the job does not retry it immediately.
2. The same reasoning now applies inside successful responses. They omit some controls that the Security posture page counts and do not name them, so both the passed count and the total can sit below the page's. Omitted controls are never treated as Passed.
3. Each run compares control `id` values with that organization's earlier responses to flag controls that vanished. Controls that no response has ever listed remain undetectable this way.